Suppose one workspace has been sending data to your bucket, and you select that bucket for a second workspace. Objects arriving there can't be taken as evidence that the second workspace's storage change has applied. For an organization setting up Enterprise Frontier Safeguards (EFS), in beta, on Claude Models on Google Cloud (Anthropic managed), the step in this situation is to hold back real traffic and check with the Anthropic account team first.